No `view` argument is needed to get a file's text when reading one memory by its `mem_...` ID. This differs from listing a Claude Managed Agents memory store (public beta, persistent text files for agents), where contents are omitted unless `view="full"` is passed, and list endpoints are where `view` chiefly matters. A single read in the Python SDK uses the full view by default:

```python
mem = client.beta.memory_stores.memories.retrieve(memory_id, memory_store_id=store.id)
text = mem.content
```

The method with this default is `memories.retrieve`, which puts the text in `mem.content`.